**Troubleshooting: An MCP SEP Did Not Make the Release**

These entries apply to Model Context Protocol (MCP) proposals (SEPs) under the release process in SEP-3398, accepted on 2026-10-14.

**Symptom: the SEP was accepted but is not in the release scope.**
Acceptance is not enough. A release-bound SEP must be Final and merged by soft freeze. The rule gives SDK maintainers a concrete specification to build and test against. If designs that were only accepted entered stabilization, unfinished specification text or conformance work would compete with bug fixes. Starting SDK implementation early, after acceptance, lowers that risk, although finalization does not depend on every SDK having implemented the SEP.

**Symptom: the authors asked for a short release delay and the date did not move.**
Unfinished work is deferred and the date holds, since slipping one release would make the next harder to plan. The proposal moves to a later cycle and has not been rejected.

**Symptom: everyone at the meeting supported the SEP, yet it was not accepted.**
Approval needs a majority of the eligible Core Maintainers, which prevents a small meeting turnout from deciding the outcome. The vote runs for seven days so that maintainers in other time zones, and those who missed the meeting, can take part. The cost of this design is that enough maintainers must participate before each deadline.

**Symptom: a finished process or extension SEP is waiting for review.**
All SEP types share the same Core Maintainer review window, so a proposal that is ready outside it can be delayed. Continue development in the Working Group and consider optional pre-review ahead of the next window.